**Q: I closed my terminal in the middle of a long chat with Claude Code about my repo. Do I have to start over and explain everything again, or can I pick up where I stopped?**

You can pick it up. Go to the directory where you were working and run `claude -c`. The `-c` flag continues the most recent conversation in the current directory, so the folder you run it from matters.

```bash
claude -c
```

To add one more request to that conversation via the SDK, combine `-c` with `-p` and a query:

```bash
claude -c -p "Check for type errors"
```

Note that `-c` goes to the most recent conversation. A specific other session is resumed by its ID or name with `claude -r`.